Three nested builders are involved in giving a Claude Managed Agents (beta) agent a policy that lets tool calls pause for approval. The outermost is the agent toolset, the middle one is the toolset's default config, and the innermost is the policy. In the Java SDK (2.63.0+), that innermost piece is `BetaManagedAgentsAutoPolicy`, the class for the `auto` policy.

```java
var policy = BetaManagedAgentsAutoPolicy.builder().build();
var defaults = BetaManagedAgentsAgentToolsetDefaultConfigParams.builder()
    .permissionPolicy(policy)
    .build();
var toolsetBuilder = BetaManagedAgentsAgentToolset20260401Params.builder()
    .defaultConfig(defaults);
```

Your event loop replies to the pauses, using `deny` when nobody is watching and never approving all of them.